**Stable invocation names for plugin skills**

To give a plugin skill the same name however the plugin is installed, Claude Code 2.1.94 changed where the invocation name comes from. The directory basename was the earlier basis; the skill's frontmatter `name` is used from that version on. The rule applies to plugin skills declared via `"skills": ["./"]`.